A program manager, Olu, has a Claude project that already carries values for 16 labels, and he needs to add a `phase` label. He expected to delete one label, wait for that call to finish, and then add the new one.

Update Project Tags (Claude Admin API, beta for eligible Claude Enterprise organizations) lets him do both in one step. A project can hold values for no more than 16 tag keys, and archived keys count toward that total. The limit is checked against the result of the request, so removing one tag and adding another together stays within it:

```json
{"tags": {"legacy_code": null, "phase": "pilot"}}
```

The project ends with 16 values. When counting, Olu must include any archived keys that still have a value on the project.